In a customer-support chat for a home-appliance brand, one message gets declined, and from then on the conversation seems stuck. Even "what are your opening hours?" comes back from the Claude API with `stop_reason` set to `refusal`. The developer's code appends every turn to the history and resends all of it to the same model.

The history is the cause. As long as a conversation still contains the turn that was declined, the same model keeps refusing later turns.

There are three ways out. The developer can delete the declined turn from the conversation, reword that turn, or, if the request was retried on another model, carry on with the model that answered the retry. When the chat runs in a message thread, the fix is different: start another thread.